Reviewers on a ski-resort conditions app like to see a client's configuration where the client is created. The Go service has Claude turn snow measurements into morning reports, and the developer has already built a `provider` value for tracing. The wish is to state on the Claude client itself which provider it uses.

The Anthropic Go SDK has a client option for this. `option.WithTracerProvider(provider)` hands an OpenTelemetry tracer provider, the object through which SDK calls are traced, directly to one client:

```go
provider := sdktrace.NewTracerProvider(sdktrace.WithSyncer(exporter))
defer provider.Shutdown(ctx)

client := anthropic.NewClient(
    option.WithTracerProvider(provider),
)
```

Here `exporter` is the app's span exporter, such as one from `stdouttrace.New(stdouttrace.WithPrettyPrint())`. A propagator is a separate matter. OpenTelemetry for Go registers none by default, so `otel.SetTextMapPropagator(propagation.TraceContext{})` is still what lets the SDK send a `traceparent` header for API spans to join the trace.